A physical therapist turned inventor learns that her rehabilitation aid sits in the first FDA device class. She wonders whether the search for comparable cleared products still applies to her.

It depends on exemption, according to the Clinical Trial Protocol skill, a Claude Code skill in Anthropic's anthropics/healthcare repository. For a Class I device, the skill's pathway decision (Step 2A.2) tells Claude to check exemption status first. Two outcomes follow.

If the device is exempt, the workflow proceeds directly to Step 3, FDA Guidance Search. If the device is not exempt, the workflow executes the 510(k) Research Track, Step 2A.3b, which queries the FDA's 510(k) Database and extracts details from 3-5 recent predicate devices.

The skill's README notes that its protocols are preliminary and do not substitute for FDA Pre-Submission meetings or legal review.